Every Friday a junior analyst has to write a recap of the Jakarta market: whether overseas investors were buying or selling, which stocks rose and fell most, and which sectors money moved toward. The Invezgo connector for Claude covers each of those topics on the Indonesia Stock Exchange. Its listing includes foreign flow, described as net buy/sell asing (asing being the Indonesian word for foreign), along with top gainers and losers, top accumulation, momentum and sector rotation. The analyst can gather the recap through questions to Claude in English or Bahasa Indonesia. For a single company, the listing offers the sample prompt "Show foreign net buy for BBCA this week". The connector needs an Invezgo account with an active ADVANCE, PRIME, MAX or ELITE plan, and sign-in is through OAuth.